Two law school friends compare notes. Grace handles commercial work in-house at a software company, and Malik litigates at a firm. Each wants to know what to install first. The Legal Builder Hub plugin's cold-start interview maps a user's practice profile to a starter pack, a recommended first set of plugins and community skills, and both of their profiles have an entry.

For an in-house commercial lawyer in tech, the recommendation is the commercial-legal plugin plus lpm-skills for matter intake and scope control. For firm litigation, it is the litigation-legal plugin plus lpm-skills for matter planning and budget. Both packs draw on lpm-skills, one of the GitHub registries that the hub browses, but for different tasks. Grace and Malik each run `/legal-builder-hub:cold-start-interview`, read the description of each recommended skill, and pick; the skill tells Claude to install nothing without a yes.